**Reference comparison: the Files API with and without `files-api-2025-04-14`**

The Claude Files API has left beta, so new integrations send no beta header. Older ones may still send `anthropic-beta: files-api-2025-04-14`. That remains valid: such requests keep working with the beta response shapes, and moving off the header is your choice.

| Behavior | Header sent | Header absent |
| --- | --- | --- |
| List response | `{ data, has_more, first_id, last_id }` | `{ data, next_page }` |
| Selecting results | `before_id`, `after_id` | `page` set to the previous `next_page`, or up to 100 `ids[]` |
| `expires_at` | Not returned | Always included, `null` if the file never expires |
| `Content-Type` on the file part | Required | Optional, detected if left out |

Once the header is gone, `before_id` and `after_id` are rejected with a 400 error. Loops built on them should move to the `page`/`next_page` cursor or to the SDK's auto-pagination helpers.

SDK users drop the header by changing namespace:

| Language | From | To |
| --- | --- | --- |
| Python, TypeScript, Ruby | `client.beta.files` | `client.files` |
| C#, Go | `client.Beta.Files` | `client.Files` |
| Java, Rust | `client.beta().files()` | `client.files()` |
| PHP | `$client->beta->files` | `$client->files` |

Remaining in the beta namespace achieves the migration only on SDK releases that no longer send the header. Earlier releases add it there even if you supply no beta names.

One practical sign helps in diagnosis: if your file objects have no `expires_at` field at all, the beta header is probably still on your requests.